**Blank answers from a title generator after a model upgrade**

A feature that generates short titles shows nothing after moving to Claude Fable 5.2: each response holds a `thinking` block, no text, and `stop_reason: "max_tokens"`. On Claude Fable 5.1, a prompt line asking for no deliberation usually kept thinking out of the way. At `medium` effort and higher, Claude Fable 5.2 thinks regardless, and those tokens used up the limit. Lowering the effort level is one fix. The other is a larger `max_tokens`, the limit that thinking tokens count toward.